Comments from other editors on a Claude Code artifact follow a different rule from your own. An artifact is a live page published to claude.ai, and an editor is someone who can change it. When another editor sends Claude a comment, it can reach a session on your computer, and Claude can read the thread without you asking. Claude can answer in that thread once you've sent your own comment to Claude there, and not before. Comment watching requires Claude Code v2.1.228 or later.